**Giving each load-test call its own argument value in the MCP Inspector web client**

To make repeated calls to an MCP tool carry distinct values, type a placeholder into the tool's form: `load {{seq}}` produces a different value each time, because the MCP Inspector fills in `{{seq}}` per call. The form matters because a load test in the web client takes its arguments from whatever the form holds. Complete those fields on the Tools screen first, then choose **Load test**, the button next to **Execute Tool**.